For months, a knitting-pattern generator has asked Claude for Python that recalculates stitch counts, then run that text on its own web server. The maintainer wants the generated code to run somewhere isolated instead.

The Claude API's code execution tool fits: Claude runs code in a secure, sandboxed container. Enabling it takes one entry in the request's `tools` array, with a `type` and a `name`. Unlike a user-defined tool, it needs no input schema, and the app writes no handler, because the code runs on Anthropic's infrastructure. With the Python SDK:

```python
tools = [{"type": "code_execution_20260120", "name": "code_execution"}]

response = client.messages.create(
    model="claude-opus-5-6", max_tokens=16000, messages=messages, tools=tools
)
```

Claude handles the rest. One limit to plan around is that the container has no internet access.